**How to pull a full quarter of Claude cost**

One request to the Usage and Cost Analytics API (beta) can cover 31 days at most, so a quarter needs several requests. Calendar months fit within that cap. They also tile cleanly, because `starting_at` is included in a range and `ending_at` is excluded. The instant `2026-08-01T00:00:00Z` can close July and open August without being counted twice. Write each boundary as an RFC 3339 timestamp with a UTC offset.

```python
import anthropic

client = anthropic.Anthropic()

edges = [
    "2026-07-01T00:00:00Z",
    "2026-08-01T00:00:00Z",
    "2026-09-01T00:00:00Z",
    "2026-10-01T00:00:00Z",
]

for start, end in zip(edges, edges[1:]):
    rows = client.beta.organization.analytics.cost.list(
        starting_at=start,
        ending_at=end,
        group_by=["model", "cost_type", "token_type"],
    )
    for row in rows:
        print(start, row.group.model, row.group.cost_type,
              row.group.token_type, row.cost.amount)
```

Pass `ending_at` explicitly. Left out, it becomes `starting_at` plus 31 days, or the current time if that is sooner, and a September query could then run one day into October.

For each month, this Python loop prints every model's `web_search`, `code_execution`, and `session_usage` rows, along with five `tokens` rows that separate the token types. The `cost_type` dimension produces the split by kind of charge and `token_type` subdivides the token charge. Both exist only on `GET /v1/organizations/analytics/cost`, neither uses one of the five `group_by[]` slots, and both ignore `limit`, so pages may run longer than the size requested.

Before going further back, check the lower bounds: `starting_at` has to fall on or after January 1, 2026 and inside the last 456 days. Grouping by claude.ai project or project tag brings different limits on range, bucket, and `ending_at`.